`while response.stop_reason == "tool_use":` is the loop condition for multi-turn tool use with the Claude API in the Anthropic Python SDK. Each pass runs the tools that Claude requested and sends a follow-up request, and the loop exits once Claude stops asking for tools. The history list begins with the original user message. This outline follows the Claude Cookbook's example for Claude Sonnet 5.5:

```python
full_conversation = [user_message]
while response.stop_reason == "tool_use":
    full_conversation.append({"role": "assistant", "content": response.content})
    tool_results = []  # fill with one tool_result per tool_use block
    full_conversation.append({"role": "user", "content": tool_results})
    response = client.messages.create(
        model="claude-sonnet-5-5",
        max_tokens=16000,
        thinking={"type": "adaptive", "display": "summarized"},
        output_config={"effort": "xhigh"},
        tools=tools,
        messages=full_conversation,
    )
```